Elena is moving a networking library to Rust. One routine in the old code did raw pointer work that cannot be expressed safely, while elsewhere an agent wrapped ordinary logic in `unsafe` just to quiet borrow checker complaints. She needs a rule that tells the two apart.

Section 3 of the Claude Code Migration Kit's `templates/RULEBOOK.md`, "The sanctioned escape hatch," gives translations that can't be expressed safely exactly one pressure valve, used visibly. Its example allows `unsafe` where the original code was already unsafe, and never to silence the borrow checker on safe logic. Every use carries a justification comment in this form:

```
// SAFETY: <why this is sound>
```

If Elena adopts the example rule, the pointer routine keeps `unsafe` with its comment filled in, and the wrapped safe logic has to be translated without it.